A veteran analyst at a grocery chain has agreed to share what she knows about the company's data, but she dreads being handed a long questionnaire to fill in at once.

The data-context-extractor skill, from Anthropic's Data Analyst plugin, is written differently. Once schema discovery is finished, it tells Claude to ask five core questions "conversationally (not all at once)". The topics are entity disambiguation (what "user" or "customer" really means), primary identifiers (which ID names an entity), key metrics (the most requested numbers and how they are calculated), data hygiene (what must always be filtered out) and common gotchas (the mistakes new analysts make). For each question the skill also gives Claude a list of details to listen for in the answer. This interview is Phase 2 of Bootstrap Mode, which builds a new data analysis skill from scratch.